On a Monday, support agents at a smart-thermostat maker found Claude answering differently in Slack, and nobody had seen the change coming. The company already runs its cloud setup from Terraform, where each change appears as a plan before it lands.

That team matches the case for managing Claude Tag (Claude in Slack) with Anthropic's Terraform provider: its other configuration lives in Terraform, and it wants a plan to review before Claude's settings change. With the `anthropic_beta_claude_tag_*` resources, which call the Claude Tag API, those changes pass through the same review as the infrastructure.

The thermostat maker's firmware group is in a different position, because it runs a pipeline of its own. For such a team the better choice is to sync settings from version control with the Claude Tag API directly. Either way, the API is a beta available only to Claude Enterprise organizations.